**I went looking for the iMessage plugin's access settings and there's no file there. Does that mean anyone can message my Claude Code assistant?**

No, a missing file means the defaults apply, and they are restrictive. The iMessage channel plugin for Claude Code keeps its access policy at:

```
~/.claude/channels/imessage/access.json
```

When that file doesn't exist, the plugin uses `dmPolicy: "allowlist"` with an empty allowlist. The `dmPolicy` value is the policy for direct messages, and the allowlist is the set of sender handles (phone numbers or email addresses) that are let through. With nobody on the list, other senders don't reach the assistant. Texts you send to yourself still work, because self-chat always bypasses the access gate.